Stream first or message first? In a TypeScript client that runs custom tools for Claude Managed Agents (beta), the answer depends on which loop you use. "Open the event stream, then send the `user.message`" is the rule for the basic streaming loop, the simple `for await` over `client.beta.sessions.events.stream`. "Send the `user.message`, then start the loop" is the rule for the reference custom tool loop, the version that handles restarts. That second loop reads history on startup and exits right away if the latest turn has finished.